A support technician, Priyanka, is chasing an error that a user saw in the company's Claude setup. The user has since switched to a claude.ai login, and Priyanka is about to ask him to switch back before he collects logs.

He can stay where he is. A Claude Desktop diagnostic report includes app log lines from both Claude Desktop on third-party (3P), the mode that runs on the organization's inference provider, and standard Claude Desktop, whichever mode the user creates it in.

The same holds for the `.zip` file from **Help > Troubleshooting > Show Logs in Finder**, which on Windows is **Show Logs in File Explorer**. When Priyanka reads the result, she should expect lines from both modes, so some entries may come from the mode she isn't investigating.